A code-review bot's monitoring script crashes on one refused call because the part of the event that explains the policy is missing. The call named `web_fetch`, which the team had turned off.

This is expected in Claude Managed Agents. Most tool-use events include an `evaluation` object naming the permission policy that produced the outcome. When the agent names a tool that is not enabled in the session, the server denies the call without evaluating any policy. The event therefore has `evaluated_permission: "deny"` and no `evaluation` object, which also means there is no `reason_code` to read.

The script should check whether `evaluation` exists before looking inside it. For such a denial, the thing to inspect is whether the named tool is enabled. If the bot needs to read URLs, its `configs` entry in `agent_toolset_20260401` can be changed to:

```json
{ "name": "web_fetch", "enabled": true }
```